**Does IP allowlisting apply to federated tokens, or only API keys? And does it work on cloud platforms?**

**Answer:** On the covered Claude Managed Agents (beta) endpoints it applies to both: requests with an API key and requests with an access token from Workload Identity Federation. With the allowlist on, covered endpoints, including those for agents, sessions, and vaults, reject requests from addresses that aren't listed. A leaked key or token becomes much harder to use on those endpoints.

IP allowlisting is in beta, and for Managed Agents it works only on the first-party Claude API. Consider it if your organization's requests come from fixed public IP addresses that you control.